**Two model names change when an executor is upgraded**

A pairing that is valid on Claude Opus 5, such as that model taking advice from Claude Fable 5.1 or from Claude Opus 5 itself, stops working once the executor (the model running the request) becomes Claude Fable 5.2. The request returns a 400 error because the new executor takes advice only from Claude Fable 5.2 or Claude Mythos 5.2. This rule belongs to the advisor tool, which is in beta. To satisfy it, point the advisor's `model` at `claude-mythos-5-2` or `claude-fable-5-2` whenever you switch the executor.